**Q: Does Anthropic's single agent loop kit come with its own eval builder and tuner, or does it use something else?**

It uses commands that Claude Code already has. The kit (GitHub repository anthropics/single-agent-loop-kit) helps move a system of a router and specialist subagents toward one agent loop, and its steps hand off to existing Claude Code commands instead of rebuilding them. In step 1, the baseline, where today's system gets scored, it uses `/claude-api build-eval` to build or extend the eval. Later, when a fold comes up short, it uses `/claude-api hillclimb` to tune a skill or tool description. A fold is the change that turns a subagent into a skill and tools in the main agent.